A tax-form helper for freelancers is about to get an overhauled set of agent procedures. The developer wants to try the draft on a `procedures-v2` branch, and her first idea is to fork the repository so that the draft becomes the default branch.

No fork is needed in Claude Managed Agents (beta). Skills, the `SKILL.md` instruction folders under a repository's root `.claude/skills`, are discovered from whatever state of the repository is checked out. The `github_repository` resource has a `checkout` field (`Checkout` in C# and Go) that selects a branch or a commit. When it is set, the session finds the skills as they exist at that branch or commit. When it is absent, the default branch is used.

She points `checkout` at her draft branch and starts a new session, since the scan happens only at session start.